**Rejected requests and filtered calls: two moments of enforcement**

Web tool restrictions in Claude Managed Agents (beta header `managed-agents-2026-04-01`) show up at two different times, and the signals differ. The settings in question sit on the `web_search` and `web_fetch` entries of the agent toolset.

*When the configuration is submitted.* Four kinds of request trigger validation: creating an agent, updating an agent, and creating or updating a session that supplies `tools`. A format or limit violation produces a 400 `invalid_request_error`. For a malformed domain, the message gives the list name and the zero-based position, for example `allowed_domains.0: IP addresses are not supported; provide a plain hostname like "example.com"`.

A well-formed setting can still be refused on these same requests, because three checks depend on the search and fetch providers:

- `allowed_domains`, the list of the only hosts a tool can reach, contains a domain that Anthropic's crawler is not allowed to access.
- `user_location.country` names an unsupported country, and the message ends in `user_location.country: not a country the search provider supports`. The `user_location` object localizes `web_search` results and has the same fields as the Messages API `user_location` parameter.
- `user_location.timezone` is not a valid IANA time zone name.

One more check applies only to cloud environments with `limited` networking. There, session create and session update compare `allowed_domains` with the environment's `allowed_hosts`.

*While the agent is working.* An accepted domain list then governs individual tool calls. `web_search` leaves out any result that its list does not allow. `web_fetch` answers a disallowed URL with an error result to the agent: the `agent.tool_result` event carries `is_error: true`, and its content names `url_not_allowed`. An application that wants to notice blocked fetches can watch for that event.